Failure categorization is the round that replaces content tuning when an eval hill-climb on a Claude-powered app stalls, meaning the test score has not cleared the noise band for two or three consecutive rounds. Every remaining train-split failure is bucketed by root cause. Doing so exposes two patterns that the per-round analyzer, which picks each round's target, cannot find. One is the long tail, made of many small failure buckets. The other is mid-run grader drift, where a rubric is subtly wrong for one feature or a canonical answer has gone stale.